`tool_choice` is the Messages API object that holds the off switch for parallel tool use, Claude's ability to call several tools in one response. The behavior is on by default, and setting `disable_parallel_tool_use: true` inside `tool_choice` turns it off. The flag is not a top-level request parameter. Managed Agents differs: parallel tool use is always on there. In a Python SDK call to `client.messages.create`, the argument reads:

```python
tool_choice={"type": "auto", "disable_parallel_tool_use": True},
```